**How long does a user profile enrollment link stay valid?**

*I assumed a week or so, like most invite links. My plan is a nightly job that pre-generates them for new Claude API user profiles.*

Roughly one hour from creation, and the exact cutoff is the `expires_at` value in the response. An enrollment link sends your end customer to Anthropic's Verification Portal to link their user profile to their organization, and it stops working at that time.

A nightly batch would mostly produce dead links. Generate each one at the moment the end customer asks for it, for example when they click a button in your product. Avoid creating it in advance and mailing it to someone who may open the message later.